**Where to write an MCP tool's error messages in Python**

A developer who wants Claude to receive a helpful explanation when a tool fails puts that explanation in the same code that does the tool's work. This placement follows from how version 2 of the MCP (Model Context Protocol) Python SDK defines tools: each one is a Python function, so its error messages go in that function's body. In this sketch, they belong within `book_room`:

```python
@mcp.tool()
async def book_room(room_id: int, day: date, hour: int) -> dict[str, Any]:
    response = ...  # send the booking to the booking API
    ...  # checks and error messages go here
```